**The command that's supposed to stop my old tunnel client printed nothing at all. Is that a pass or a fail? (Claude Enterprise MCP tunnel, Docker Compose, replacing the connect token.)**

One empty result is neither, so run it again:

```bash
sleep 5; docker logs "${NEW:?}" 2>&1 | grep "at capacity" ||
  { docker logs "$NEW" 2>&1 | grep "relay authenticated" && docker stop "$OLD" && docker rm "$OLD"; }
```

`$OLD` and `$NEW` hold the IDs of the original and second tunnel client containers. Seeing `relay authenticated` means you continue. A second empty run, or `at capacity` on any run, means the switch failed and you move to recovery. The first recovery step is removing the second tunnel client, done from the shell where you ran the switch.